**Answers that show where they came from**

A business school teaching assistant wants students to question a shareholder letter and check each answer against it. Her prompt tells Claude to copy out supporting quotes, which makes the replies long.

The Claude API's citations feature fits better. Prompt-based techniques often require full quotes in the output, which raises output tokens and cost, while citations arrive as structured data. All current Claude models support them. In the Python SDK, the user message holds a document block with citations enabled, followed by a text block with the question:

```python
import anthropic
import base64

client = anthropic.Anthropic(api_key=ANTHROPIC_API_KEY)
MODEL = "claude-sonnet-5-5"

with open(pdf_path, "rb") as f:
    pdf_data = base64.b64encode(f.read()).decode()

response = client.messages.create(
    model=MODEL,
    max_tokens=2048,
    messages=[
        {
            "role": "user",
            "content": [
                {
                    "type": "document",
                    "source": {"type": "base64", "media_type": "application/pdf", "data": pdf_data},
                    "title": "Amazon 2023 Shareholder Letter",
                    "citations": {"enabled": True},
                },
                {
                    "type": "text",
                    "text": "What was Amazon's total revenue in 2023 and how much did it grow year-over-year?",
                },
            ],
        }
    ],
)
```

For a PDF, each citation locates its passage by page number only.